While a technician is at the machine testing candidate causes, Claude has no further work on the breakdown until the technician finishes. The wait comes from the physical job itself, and no approval checkpoint enforced by the plugin is involved. That is how Anthropic's Claude for Manufacturing plugin characterizes step 4 of its five-step `breakdown-to-next-report` skill, saying of it, "The chain pauses here by nature".